The check to make before leaving a long Claude Code task has two steps: list what Claude will need, then find out where each item lives. The answers guide the choice of where to run it. Items that exist only on your machine point to Remote Control, which keeps the session local and needs the computer on. If everything is in your GitHub repository, a cloud session, which runs in a cloud VM from a fresh clone, can take the task. Apply this check to any other work you hand to Claude and won't be watching.